Safety Case responses under Enterprise Frontier Safeguards (EFS, in beta) are due within 7 calendar days, and Anthropic may take action if a platform misses that window. A Safety Case appears when automated review finds possible misuse. On Claude Models on Google Cloud (Google managed), the platform investigates it and saves a response file in the bucket where the case appeared, since the Safety Cases API isn't available there. The file is named for the case's `id`, which is a UUID with no `rvc_` at the start.